**`append()` and `load()` in `RedisSessionStore`**

`append()` and `load()` are the write and read methods of `SessionStore`, the Claude Agent SDK for Python's transcript storage protocol. In the reference Redis adapter, `RedisSessionStore`, each `append()` issues an `RPUSH` together with an index update, both inside a single `MULTI`. `load()` is `LRANGE 0 -1`, which returns the whole list. The lists are unbounded, and the adapter is reference code that is not maintained for production use.